**Worked example: a one-pager from the middle of a conversation**

Suppose a product manager has spent a conversation with Claude analyzing some uploaded files and now wants a printable one-pager. This walk-through applies the Claude Design practices that Anthropic product designer Nate Parrott described on July 24, 2026. Claude Design is Anthropic's beta tool for visual work.

**Asking in place.** She asks for the design without leaving the conversation. Claude builds from the files and analysis already there, and it also references her memory, projects, and skills. Had the page depended on outside information, connectors and web search would have worked as well.

**Showing the layout.** She can picture the arrangement but cannot put it into words. Parrott's advice for that situation is to draw it on paper and upload a photo, so she sketches the page and attaches a picture.

**Widening, then narrowing.** Next she asks for ten options. Most miss, as Parrott warns they will, but he also expects one or two to be good, and here two are. She borrows his follow-up line word for word: "I like option B and a little of option D. Give me five riffs that smoosh those together."

**Finishing by hand.** One riff is close, but a heading is too large and a caption has a typo. She does not prompt for these. Claude Design's direct editing tools let her rearrange, delete, edit text, resize and change colors herself, and direct edits use no tokens. Parrott recommends making this last mile manual, since small calls like sizing and alignment are better eyeballed.